Plain text such as a three-line weather report for New York travels back to a Model Context Protocol (MCP) 2026-07-28 client as a block of type `"text"` in the result's `content` array. The server repeats the request's `id` on its reply, here `"call-tool-example"`, and marks the call as successful with `"isError": false`. Put together, this is a full response to `tools/call`, the method that invokes a tool:

```json
{"jsonrpc": "2.0", "id": "call-tool-example", "result": {"resultType": "complete", "content": [{"type": "text", "text": "Current weather in New York:\nTemperature: 72°F\nConditions: Partly cloudy"}], "isError": false}}
```